**Q: What happens at `tool.offer` when sec-default can't get the policy, and how often is the answer recomputed?**

If Claude Code's sec-default mod has no policy to read at `tool.offer`, or if its hook fails before it passes the tool on, every tool continues past the user tier, meaning the hooks of the plugins a person installed are skipped for that event.

As for freshness, the policy is read through the memo, and a loop holds on to each answer until a mod makes it ask again:

```ts
$.ui.invalidate("tool.offer")
```

That second ask runs the sec-default hook just as the first ask did.